The `tres-erp-rule-suggestions` skill, which belongs to the TRES Finance plugin for Claude Code, states how to fill the parts of an `upsertRule` input that a rule does not use. All unused filter fields should be empty arrays, and all unused account fields should be null. In its example rule "ETH Inventory", only the inventory account is set, so the remaining accounts read:

```json
"income": null,
"expense": null,
"fee": null,
"gain": null,
"loss": null,
"unrealizedGainLoss": null
```